Being absent from Amazon Bedrock and from Microsoft Foundry (hosted on Azure), yet present on Microsoft Foundry (hosted on Anthropic), Claude Models on Google Cloud, Claude Platform on AWS and Amazon Bedrock (bedrock-runtime), is a pattern that fits two models in the availability of Messages API classifier refusals. A classifier refusal is a successful response, with `stop_reason` equal to `refusal`, to a request that a safety check declined. The two models with this coverage are Claude Opus 5.6 and Claude Fable 5.2.